**Q: Chief of staff agent, `strategic-brief` command: which subagents does it use?**

Two: `financial-analyst` and `recruiter`. A subagent is a helper agent that takes on one delegated piece of the work. The `strategic-brief` slash command, part of the Claude Agent SDK chief of staff example in Anthropic's claude-cookbooks repository, gives Claude the instruction "Coordinate with both the financial-analyst and recruiter subagents to provide:" and then lists the parts of the brief. Two headings assign the work explicitly:

```markdown
## Financial Analysis (via financial-analyst)
## Talent Perspective (via recruiter)
```

The `financial-analyst` subagent is responsible for the Financial Analysis part and the `recruiter` subagent for the Talent Perspective part. The other three headings in the command, Executive Summary, Strategic Recommendation and Alternative Options, name no subagent.